The pull request template of the GitHub repository anthropics/claude-cookbooks ends with a note to contributors. It warns: "Pull requests that do not follow these guidelines or lack sufficient detail may be closed." The reason it gives is that this helps maintain high-quality, useful cookbooks for the community. Contributors who are unsure about any of the requirements are asked to open an issue and discuss the matter before they submit a PR.